# When the subagent's report is missing from `last_assistant_message`

If a `SubagentStop` hook in Claude Code v2.1.271 or later finds only brief closing text, or none, in `last_assistant_message`, the report may have been delivered earlier through a tool call. To capture it, read `tool_input.message` in a `PreToolUse` or `PostToolUse` hook. The tool to match is `SubagentHandback`, and this behavior applies to subagents that run with it.

```json
{
  "hooks": {
    "PreToolUse": [
      {
        "matcher": "SubagentHandback",
        "hooks": [
          { "type": "command", "command": "/path/to/script.sh" }
        ]
      }
    ]
  }
}
```